**How much weight does text in a `role: "system"` message carry?**

*If I paste a scraped forum thread into a mid-conversation system message as background, Claude just reads it as reference material, doesn't it?*

No. A mid-conversation system message (a `role: "system"` entry appended to `messages` in the Claude Messages API) is handled as operator instructions, and supported models such as Claude Opus 5.5 follow what it says. Whatever you place there gains operator-level authority, whoever wrote it. A forum post containing commands would speak with the same standing as your own rules.

Untrusted text from outside the conversation therefore must never go directly into a system message. That covers web content like your thread, retrieved documents and raw tool output. Deliver such material in `tool_result` blocks.